Claude Mythos Preview is listed as supporting task budgets on the Claude API alone. Task budgets are a Messages API beta that gives the model an advisory token allowance for a full agentic loop. The task budget model lists for Claude Platform on AWS, Claude Models on Google Cloud (Anthropic managed and Google managed) and Microsoft Foundry (hosted on Anthropic and hosted on Azure) do not include Claude Mythos Preview.